**Q: One MCP server my client talks to returns `tools/list` with no `nextCursor` field at all, even on the very first response. Is that server broken?**

No, that's a normal response. In the Model Context Protocol (MCP), `nextCursor` is an optional field that a server includes if more results exist. Clients SHOULD treat a missing `nextCursor` as the end of results, so a first response without it means you already have the whole list. MCP clients SHOULD also support both paginated and non-paginated flows. Your client should handle a server that returns everything in one response as well as a server that spreads its results across several pages.